`openid`, `email` and `https://www.googleapis.com/auth/claude.api` are the three scopes the Claude Console requests in Claude Models on Google Cloud (Anthropic managed). The `email` scope is also written `https://www.googleapis.com/auth/userinfo.email`. When an administrator allows the app in the Google Admin console and picks **Specific Google data** under **Access to Google data**, the app can request only the scopes the administrator specifies, so all three have to be specified.